**Keep the refusal branch in your code**

Can an application delete its refusal handling once the Claude API is told to retry on other models? It can't. A declined compaction summary comes back as a refusal, and so does a refusal that arrives while a streamed tool-use block is still open. The same holds when the category is excluded or default routing offers no model for it. On a message thread, a fallback model might be skipped. Setting `fallbacks` in server-side fallback (beta) removes none of these exceptions.